**Comparison: three places where a merchant change gets approved**

In the merchant agent of anthropics/commerce-agents, a staged change is a proposed write that waits for `apply_change`. The setting `require_host_approval` defaults to `True`. While it is on, `apply_change` succeeds only when the change id appears in `MerchantSessionState.approved_change_ids`, and nothing but host code writes there. An operator who types an approval into the chat has set nothing.

The repository contains three approval surfaces:

| Surface | Where it lives | How approval happens |
|---|---|---|
| Portal | `examples/demo_common/merchant.py` | The `/changes/{change_id}/apply` route |
| Agent SDK runtime | `merchant_agent_sdk/merchant_tools.py` | `MerchantToolset.host_approve`, prompted per change by `merchant-agent/runtime-agent-sdk/main.py` |
| Hosted agent | The hosted manifest | `always_ask` on `apply_change` |

The hosted agent differs from the defaults in two settings. First, the MCP server's config sets `require_host_approval=False`. Its `default_config` already does so, and a config that a developer passes in must do the same, or every apply is held. Second, the MCP server turns off `stage_shows_preview`, the default-on setting that makes staging tools emit the `change_preview` card, because the server's executor events do not reach the operator. The hosted agent calls `present_change_preview` instead, a tool that can also show an earlier change again. On every surface, showing a preview marks nothing as approved.

Approval settings are chosen per deployment. Both `require_host_approval` and `approval_surface` render into the static prompt and into refusals, so altering either one means a redeploy. The value of `approval_surface` should name the surface that the deployment really uses.